**How many keys a Claude Enterprise organization can have**

An internal-tools developer at an architecture firm is rolling out Claude Enterprise. His draft plan lists a separate encryption key for the design, finance, and marketing departments, each created in the firm's cloud account.

That plan needs revising. With customer-managed encryption keys (CMEK), a key kept in the firm's key management service wraps the data keys that Anthropic uses to encrypt stored data. On Claude Enterprise, a CMEK key protects the whole organization, and the organization can have only one key. He should plan for a single key that covers all three departments.

The scope depends on the product. On Claude Platform, Claude Platform on AWS, and Claude Models on Google Cloud (Anthropic managed), a key protects a workspace and one key can serve several workspaces. A design borrowed from those products does not carry over to Claude Enterprise.